After a trial month, the office manager at a small architecture practice decides to cut off the access that she gave Claude to the firm's books, and she wants it to end immediately. The firm uses SuperBooks, bookkeeping software for freelancers and small teams, through the SuperBooks connector. According to the SuperBooks listing in the Claude marketplace, the connector's credentials can be revoked instantly from Settings > Developer, so that is where she goes. A colleague who plans to keep his own connection asks how much traffic it can carry. The listing gives that figure too: credentials are rate-limited to 120 calls a minute.